Callum manages tooling at a retailer on a Claude Enterprise plan. He chose a starting model for Claude Code in the claude.ai admin console, and it works for most staff. The group whose traffic goes through the company's LLM gateway never picked it up.

The organization default model (Claude Code v2.1.196 or later) reaches only sessions authenticated with the Anthropic API. Everywhere else, LLM gateway deployments included, the way to set a default is the `model` key in managed settings:

```json
{
  "model": "claude-sonnet-5"
}
```

This example starts those users on Sonnet 5. The `model` key sets the initial selection and enforces nothing, so users can still open `/model` and pick something else. Callum should note that the reach differs from organization model restrictions, the console control for disabling models, which does extend to LLM gateway deployments unless a gateway credential or company sign-in is used.